A startup CTO sees zero findings after scanning his entire monorepo and asks whether that means clean or merely unexamined. On a whole-repository scan, the Claude Security plugin for Claude Code requires its inventory to account for every top-level directory as either scanned or explicitly skipped. The field `coverage.completenessCheckOutcome` records how that check went. With `"checked"`, the whole tree is accounted for. With `"partial"`, some directories were neither scanned nor skipped, and the report lists every one from `coverage.unaccountedTopLevelDirs`. With `"not-checkable"`, the directory list was not supplied, was unreadable, or was empty while the inventory named subdirectories, so the report says plainly that completeness could not be checked. The value `"not-applicable"` covers a diff, commit or scoped scan, or a low-effort run with no inventory. He will find the outcome in the Coverage section of `CLAUDE-SECURITY-RESULTS.md`.